**My `ant` binary is pretty old. Will it handle file-based Claude Managed Agents setup, and does login differ on AWS or Google Cloud?**

Run `ant --version`. File-based setup with `ant apply` expects 2.18.0 or newer, so install or upgrade if yours is missing or older.

Login depends on the platform. On Claude Platform on AWS, set `AWS_REGION` and `ANTHROPIC_AWS_WORKSPACE_ID` in place of `ant auth login`. On Claude Models on Google Cloud (Anthropic managed), use the latest `ant` with that platform's own CLI setup, again in place of `ant auth login`.

If you'd rather not use the CLI, or it can't be installed, the SDK alternative is a run-once script that calls `environments.create()`, then `agents.create()`, and saves the IDs.